**Q: After I file an issue on Claude Cookbooks, my understanding is that it gets labeled first, and that for proposals the maintainers later say whether it fits their roadmap. Have I got that right?**

Yes, those are the first and third of four stages. The issue guidelines for anthropics/claude-cookbooks, in `.github/ISSUE_GUIDELINES.md`, describe this sequence after you submit:

1. **Triage**: the maintainers label and categorize the issue.
2. **Discussion**: they may ask clarifying questions.
3. **Decision**: for proposals, they indicate whether it fits their roadmap.
4. **Action**: accepted items get scheduled for work or PR review.

Clarifying questions in the Discussion stage are possible but not certain, and the Action stage applies to accepted items.